**Q: I need to write up dosing, product storage, blinding and rescue medication. Are those scattered around the template in the anthropics/healthcare clinical-trial-protocol skill, or grouped somewhere?**

All four fall under Section 6, Study Intervention, of `FDA-Clinical-Protocol-Template.md`. It has five subsections:

- 6.1 Study Intervention(s) Administration, with 6.1.1 Study Intervention Description and 6.1.2 Dosing and Administration
- 6.2 Preparation/Handling/Storage/Accountability, with 6.2.1 Acquisition and accountability; 6.2.2 Formulation, Appearance, Packaging, and Labeling; 6.2.3 Product Storage and Stability; and 6.2.4 Preparation
- 6.3 Measures to Minimize Bias: Randomization and Blinding
- 6.4 Study Intervention Compliance
- 6.5 Concomitant Therapy, with 6.5.1 Rescue Medicine

Dosing goes in 6.1.2, storage in 6.2.3, blinding in 6.3 and rescue medication in 6.5.1.